Being a custom tool isn't always enough for a call to stay open while its work finishes. On the Claude Messages API, a `run_tests` call can normally be answered with `status: "running"` and completed later. That stops being true when the request no longer defines `run_tests`. It's also untrue when the call came from Claude's code, which is programmatic tool calling. Both cases are exceptions to async tools, the feature of Claude Opus 4.8 and newer models that allows such deferred results.